**Go developer here. Is swapping `/bedrock` for `/aws` at the end of my import path enough for Claude Platform on AWS?**

That depends on which Bedrock path you start from. The Go SDK package for Claude Platform on AWS is:

```
github.com/anthropics/anthropic-sdk-go/v2/aws
```

A `bedrock-mantle` integration (the Messages API on Amazon Bedrock) uses `github.com/anthropics/anthropic-sdk-go/v2/bedrock`. It already contains `/v2`, so replacing the last segment gives the right package.

A `bedrock-runtime` integration (InvokeModel and Converse) uses `github.com/anthropics/anthropic-sdk-go/bedrock`, which has no `/v2`. Changing only the final segment there leaves you with the wrong path, because the Claude Platform on AWS package includes `/v2` before `/aws`. Copy the full path above rather than editing the old one. The platform-specific client for Claude Platform on AWS is in beta.